On Linux or WSL2, a Bash command in Claude Code can run into filesystem limits although you never turned the sandbox on. Check whether `CLAUDE_CODE_SUBPROCESS_ENV_SCRUB` has the value `1`, because some limits stay in force on those two platforms while it does. Apart from that exception, commands are unsandboxed by default when the `sandbox.enabled` setting is `false`.